Prompt-assembly regressions in Claude prompt caching commonly come from three kinds of change. The first is a new dynamic field placed in the system prompt. The second is a feature that rewrites conversation history. The third is a tool list that is no longer deterministic. Caching is a prefix match on the exact bytes of the rendered prompt, in the order `tools`, `system`, `messages`, so any of these edits invalidates everything after the changed point. Requests keep succeeding while they miss the cache.